A brand's digital team that wants to direct an adaptive website needs a place to state its business objectives and test them before launch. In Netomi's ADX Studio, the team writes those objectives in natural language, Claude weighs them against the brand's products, policies and competing priorities, and a simulation shows how customers in different circumstances would experience the result ahead of going live. The interface where this happens, as Netomi CEO Puneet Mehta describes it, is powered by Claude and is named Cortex.